"Recurring" names Tier 3 of the causes that break preserved thinking, the Claude API check that ties `thinking` blocks to unchanged history on models such as Claude Sonnet 5.5. The tier covers tail-kept compaction, background compaction, rolling truncation and a pinned document rewritten every turn. In background compaction, a second request writes the summary while the session continues, and the summary is then swapped in. These causes hit every conversation that reaches them, so the prescribed action is to measure the drops and then decide.